**What happens to events received before a stream error (TypeScript)**

Suppose a streamed response from Claude fails partway, after several events have already come in. Those earlier events are not dropped. The Anthropic TypeScript SDK delivers them to the consuming loop first, and the error is raised once they have been handed over. This events-first, error-second ordering is how a `for await` loop behaves when the stream it reads fails.

```ts
import Anthropic from '@anthropic-ai/sdk';

const anthropic = new Anthropic();
const received = [];

try {
  for await (const event of anthropic.messages.stream({
    model: 'claude-sonnet-5-6',
    max_tokens: 1024,
    messages: [{ role: 'user', content: 'Write a long story.' }],
  })) {
    received.push(event);
  }
} catch (error) {
  console.error(received.length, error);
}
```